**Q: Zoom Scribe: what processing modes exist, and how do they differ?**

Scribe has two, according to the Scribe skill in the partner-built Zoom plugin from the `anthropics/knowledge-work-plugins` repository.

Fast mode sends a request to `POST /transcribe` and gets the result back immediately as synchronous JSON. The skill lists it as best for one short file and for an interactive user experience.

Batch mode starts with `POST /jobs`, and the client then follows the job through status checks or a webhook, since results arrive asynchronously. The skill lists it as best for archives, long media and many files.